Direct use of local ports from inside Anthropic Sandbox Runtime (srt) works differently on each operating system. A Linux sandbox has a separate network namespace with a loopback that always works and is distinct from the host's, so the relevant option is ignored there. Enabling it on macOS permits binding and accepting on any local port plus connecting to `localhost` on any port. On Windows, where it belongs to the machine-wide install, it permits connections to loopback addresses on any TCP or UDP port. The option is the boolean `network.allowLocalBinding`, default false.